**A login log that looks too busy**

Reviewing his SSH server's log, Farid sees one developer signing in several times within minutes, along with repeated `no more sessions` lines. The developer says that she only opened Claude Desktop on her Mac.

Farid's `sshd_config` sets `MaxSessions 1`, which allows one session per connection. In SSH remote sessions, where Claude Desktop runs Claude Code on the host, that limit causes extra sign-ins. A device signs in at least twice each time it connects or reconnects. Expect at least one more sign-in for each terminal tab, and for each session in which the user runs commands that start with `!`.

The `no more sessions` line appears when a macOS or Linux device detects the limit. It can recur, and Farid doesn't need to act on it.